**`StructuredOutput.Parse<T>(JsonElement)` and invalid UTF-8**

`StructuredOutput.Parse<T>(JsonElement)` and `StructuredOutputModel.FromJsonElement<T>` in the Anthropic C# SDK stopped copying the element to a string in version 13.19.0 (2026-12-09). Given an element with invalid UTF-8, they began throwing `JsonException` rather than `InvalidOperationException`. Neither method throws if `T` has no property for the affected value, or if that property keeps it as raw JSON (`JsonElement`, `object` or extension data). A value kept that way throws `InvalidOperationException` when it is later read as a string.